**Q: MCP tool results are text only, right? My Rust code treats every `mcp_tool_result` item as a text block.**

That assumption stopped holding in version 0.3.0 of the Anthropic SDK for Rust, released on 2026-12-18, which added images in MCP (Model Context Protocol) tool results. To use them, send the beta header `mcp-client-2026-11-21` in place of earlier MCP beta headers. In the beta types, the items inside `mcp_tool_result` content became either text blocks or image blocks. Any code that assumes text therefore needs to check each item's type before reading it, and handle the image case separately.